**I assume listing a workspace's rate limits gives me a small default page, like 20 items, and I have to raise the page size to get everything. What's the maximum?**

There is no small default page on this endpoint. When you call the Claude API's beta List Workspace Rate Limits endpoint (`GET /v1/organizations/workspaces/{workspace_id}/rate_limits`) without the `limit` query parameter, every matching entry arrives in a single page and the response's `next_page` cursor is `null`.

`limit` is optional and exists to cap the page size. It sets the maximum number of items per page and accepts values from `1` to `1000`. If you want the whole list in one response, leave it off.